Three beta features work together when the Claude API builds a document with Skills, Anthropic's packages of task instructions and helper code. Running code depends on the flag `code-execution-2025-08-25`. Downloading the finished file requires `files-api-2025-04-14`. Skills themselves are switched on by `skills-2025-10-02`. In the Anthropic Python SDK, as taught in the October 14, 2025 Claude Cookbook introduction to Skills, these strings do not go in `extra_headers`; they are listed in the `betas` argument of `client.beta.messages.create()`.

```python
betas=[
    "code-execution-2025-08-25",  # code execution
    "files-api-2025-04-14",       # downloading files
    "skills-2025-10-02",          # Skills
]
```